`orchestrator.py` and `analysis.py` are the two modules of `merchant_agent_runtime`, the package in Anthropic's `commerce-agents` repository that holds the merchant agent's Messages API turn loop. `orchestrator.py` contains the `MerchantAgent` class, meaning its constructor along with `stream_turn` and `update_memory`. `analysis.py` contains `build_analysis_delegate` and `AnalysisRunner`, which is the loop behind the `run_analysis` tool. The repository's four example APIs are host applications built around this runtime, as `examples/demo_common/merchant.py` shows.